Agents that had finished out of order used to be run again on resume, and Claude Code 2.1.353 put an end to that repetition. The release also addressed restarts: in cloud and Remote Control sessions, the work can carry on by itself after one. Both improvements apply to the Claude Code feature called workflows.